The `:rawPredict` URL on `aiplatform.googleapis.com` creates a Claude message on Google Cloud (Google managed). It takes a POST request, and its path holds, in order, the project ID from `$ANTHROPIC_VERTEX_PROJECT_ID`, the location `global`, the publisher `anthropic`, the model `claude-opus-5-5` and finally the method `:rawPredict`.

```
POST https://aiplatform.googleapis.com/v1/projects/$ANTHROPIC_VERTEX_PROJECT_ID/locations/global/publishers/anthropic/models/claude-opus-5-5:rawPredict
```